**What to tell your Anthropic account team**

Your Anthropic account team is the contact when you can't tell whether an offering on Claude Platform is promptable (open-ended instructions and output) or non-promptable (one or both reliably limited). Contact them before you go live, and describe three things: what end customers (your own customers) can enter, what they see, and how you enforce the limit. Until you have an answer, treat the offering as promptable.